**Pointed the agent at the wrong folder, and a huge workflow is now chewing through it in Claude Managed Agents. Fastest way to end it?**

Tell the agent to stop its runs in a `user.message`. With the Python SDK (beta):

```python
client.beta.sessions.events.send(
    session_id,
    events=[
        {
            "type": "user.message",
            "content": [{"type": "text", "text": "Wrong folder. Stop all of your workflow runs."}],
        },
    ],
)
```

A workflow run that gets stopped ends with the `result` `{"type": "stopped"}` on its `workflow_run.status_ended` event.

`user.interrupt` is the wrong tool here. Sent without `session_thread_id`, or with the primary thread's ID, it stops the agent's turn and ends no run. Note that the message returns 400 while the session is `idle` with `budget_reached`, and with `requires_action` unless the session has async tools, which can accept it.